To decide whether to trust an incoming call, an organization's endpoint needs a credential that it can verify. Anthropic supplies one on every request it sends to the registered endpoint, placing it in the `Authorization` header in bearer form. That credential is the Claude Tag identity token, and this direct call pattern is how a Claude Tag custom gateway connection operates, as described in the README of `anthropics/claude-tag-wif-gateway-sample`.